**What's in `~/Library/Application Support/Claude Science` on my Mac? I thought the app only used the `.claude-science` folder.**

The now-closed Claude Science desktop app uses that additional location on macOS when it opens in its own window, as opposed to a browser tab. Three kinds of data go there: window settings, logs, and the window's page storage. The page storage includes message drafts you typed but never sent. Your conversations, generated artifacts and workspace files are elsewhere, in the app's data directory, which is `~/.claude-science/` unless another folder was set.